The placeholder file `legal-clinic/references/plausibility-bands/IL.md` in Anthropic's Claude for Law School Clinics plugin has three rows for Illinois statutes of limitations, the time limits for bringing a claim. It suggests typically about 2 years for personal injury (735 ILCS 5/13-202), about 10 years for a written contract (735 ILCS 5/13-206) and about 5 years for an oral contract (735 ILCS 5/13-205). These are unconfirmed hints inside `[FILL IN]` cells, to be filled in and verified by the supervisor.